**Briefing for IT and Security Leads: Buying Tanium Cloud**

*What it is.* Tanium Cloud is listed in the Claude Marketplace under Endpoint Security and Management and is marked "Powered by Claude". The listing carries the tagline "Real-time visibility and control across every endpoint". Endpoints are the devices that an organization manages and secures.

*How to buy it.* The product is available through the Claude Marketplace, where the listing offers a "Request to buy" option. An organization that has an existing Anthropic commitment can apply that commitment to the purchase. The listing also invites buyers to contact the team to find the right path for their organization.

*What it offers a Microsoft environment.* Tanium Cloud integrates with four parts of the Microsoft security stack. Tanium data and skills surface in Microsoft Security Copilot. Endpoint telemetry streams to Microsoft Sentinel. Microsoft Defender XDR is enriched by Tanium, and Microsoft Entra ID Conditional Access receives device posture from it. Organizations that use Microsoft Intune can also rely on support for Intune co-management, which is aimed at unified, real-time device management across the estate.

*What it offers for remediation.* The listing states that vulnerabilities, misconfigurations and missing patches can be found and fixed autonomously. That capability is relevant to both IT operations and security, and the listing describes Tanium Cloud as converging the two on one platform.